**How do I find the task a workflow handed to one particular thread?**

*One thread in my Claude Managed Agents dynamic workflow run went off in a strange direction. Before blaming the worker, I'd like to know what it was actually asked to do at the start. Is that recorded anywhere?*

Yes. Look for an `agent.thread_message_received` event on that thread's own stream: it carries the first input the workflow gave the thread. In Claude Managed Agents (beta), a thread is the isolated event stream in which one agent works, so open the stream belonging to the thread you're investigating.

If the workflow also defined that thread's agent, read the `system` field on the thread's `agent` alongside it. The two together show what the workflow gave that worker.